**Is there an export step before building the eval report?**

No export or conversion is needed between finishing a round and viewing it, as long as the run uses the standard `/claude-api hillclimb` layout from the claude-api skill. The records a round leaves behind while testing a change to a Claude app are the same ones the report builder consumes. Both the full viewer and the lite builder take their data from the round's `change.*` files, its `traces/` directory, `results.jsonl` and `summary.json`.